**We run Claude Code in GitLab pipelines through Google Cloud, and another team uses Bedrock. Both of us hit auth errors this week. Should we rotate the Anthropic API key?**

Rotating it won't help, because `ANTHROPIC_API_KEY` is not used with Amazon Bedrock or Google Cloud's Agent Platform. For those providers, authentication errors in the beta Claude Code GitLab CI/CD integration call for a different checklist:

- Verify the OIDC or Workload Identity Federation (WIF) configuration, the setup that lets the job authenticate without long-lived keys.
- Verify role impersonation.
- Verify that the secret names are correct.
- Confirm the region, and confirm model availability.

On the Agent Platform side, `CLOUD_ML_REGION` holds the region; for Bedrock, the provider-specific variable is `AWS_REGION`.